**What exactly gets "blocked" by `"onFailure": "block"` in Claude Code? Same result on every event?**

No, it depends on the event. A failed hook with `"block"` set has the effect that exit code 2, the hook signal for stopping an action, has on that event. On `PreToolUse` the tool call is blocked, and on `UserPromptSubmit` the prompt is blocked.

`PermissionRequest` is the exception. Exit code 2 isn't read as a decision on that event, but a failure with `"block"` set denies the request.

The field is ignored on `Stop`, `SubagentStop`, `TaskCompleted`, and `TeammateIdle` hooks, and on command hooks with `async` or `asyncRewake`. It requires Claude Code v2.1.295 or later, or v2.1.328 or later on `mcp_tool` hooks.